A climbing club organizer adds his bot to the club's group chat, and nothing happens when members write to it. He also wants only two committee members to be able to use it.

Groups are off by default in the Telegram plugin for Claude Code, and each one is opted in individually by its group ID. Once enabled, the default `requireMention: true` means the bot responds only when @mentioned or replied to. The `--allow` flag restricts which members can trigger it, and `--no-mention` makes it process every message, though that also requires disabling Telegram's privacy mode through @BotFather.

```
/telegram:access group add -1001654782309 --allow 412587349,628194073
```

To disable the group later, he runs:

```
/telegram:access group rm -1001654782309
```